To show in code what leaving beta looked like for the Files API and the Skills API, Anthropic's changelog used a Python diff, meaning a comparison of code before and after an edit. The edit took the Files and Skills API calls, which developers can now treat as stable, and moved them off this identifier:

```python
client.beta
```